The Form Completion Assistant use case in the partner-built Zoom plugin (anthropics/knowledge-work-plugins) includes a cost-benefit analysis for co-browsing form assistance, in which support agents guide customers through forms in real time. On the cost side it gives three estimates: about $0.05 per assistance minute for the Zoom SDK, 2–3 weeks of development for the integration, and 4 hours of training for each agent.